**How to keep a canva-creator campaign under Canva's rate limit**

These steps follow the gotchas file of the canva-creator skill in Anthropic's small-business plugin. A row is one calendar entry, and candidates are the design options generated for that row.

1. **Know the numbers.** The file states that Canva caps API usage at 100 requests per minute per token, and that one design costs about 5 calls: autofill, export and polling. Ten rows at 4 candidates each come to 40 designs and about 200 calls, and parallel generation makes the load worse.

2. **Budget before generating.** Claude is to multiply rows by candidates, estimate the calls and show the result to the owner. The file's example is 8 Canva rows × 3 candidates = 24 designs and about 120 API calls, followed by a question on whether to proceed at the default of 3 candidates per row.

3. **Pace by row.** One row's 3 candidates fire in parallel, a 30-second pause follows, and then the next row starts. The file's example puts this at about 12 designs per minute, which it calls well under the quota.

4. **Stop if the quota is hit anyway.** The skill tells Claude to halt instead of looping on retries, report progress so far, and let the owner choose among dropping to single candidates, pausing an hour, or moving to captions with what is done.

The file shows what happens when these steps are skipped:

```
Calendar approved → immediately fire 4 candidates × 8 rows in parallel
→ ~160 API calls in 90 seconds → RATE_LIMIT_EXCEEDED on post 5 → loop
on retry → owner blocked.
```

In that situation the owner has four generated posts sitting unused and no clear way to recover.